**What "Deleted User" or a missing email means in a Claude API cost report**

The label `"Deleted User"` has two causes: the account was deleted, or the person left an organization that hides removed users' names. Outside those cases, a null name means the user never set one or their email address is withheld. Most former members still show their current email, though it can be withheld for them, and deleted accounts and system-minted service accounts always show null. These rules govern the `name` and `email_address` fields of a `user_actor` in Get Cost By Dimension (`GET /v1/organizations/analytics/cost`), a beta endpoint.